**Q: I've heard Europe's AI law can matter to a life sciences organization that serves European patients, and not just to one operating there. Does Anthropic's guide back that up?**

Yes. Anthropic's Enterprise AI Transformation Guide for Life Sciences addresses its EU AI Act discussion to organizations operating in Europe or serving European patients. According to the guide, the Act classifies certain life sciences AI systems, not all of them, as "high-risk," and that classification triggers extensive requirements. The guide groups them into five areas: risk management systems; data governance; technical documentation; human oversight; and robustness, accuracy and cybersecurity.